Waiting does not fix a Claude Enterprise MCP tunnel install whose requests fail because its certificate authority (CA) was revoked. The failure has two exits, handled by different people: either an Owner adds the same CA back, or you replace the CA. This situation is the result of a CA revocation that reached an install still using that CA, and it begins immediately when the CA is revoked.